Imagine a vendor whose Claude-based product lets its customers prompt the model for open-ended responses, which makes it a promptable offering. If Anthropic has not allowed that vendor to check customer eligibility on its own, every customer applies individually, either for Enterprise Frontier Safeguards (EFS, in beta) or for Legacy zero data retention. A customer that receives such a request from a software vendor skips the standard application and uses the process titled "Apply from a vendor's link."